A consultant who moved from one client's organization to another's tries to pick up an earlier conversation in a data-cleaning agent built on the Claude Agent SDK. The attempt ends in HTTP 403, and she wonders whether her new API key was mistyped.

A malformed key would produce a 401. A 403 from the Claude API has the type `permission_error` and means the API key does not have permission to use the specified resource. The general step is to review the organization's access and workspace settings in the Claude Console (https://platform.claude.com).

Her case matches a second known cause. In Claude Code and the Claude Agent SDK, continuing a conversation from another organization can trigger a 403. Before changing any workspace settings, she should check which organization the conversation came from and whether it differs from the one she is using now.